An analyst saved a session in which her Claude Code plugin walked through a sales dataset exactly as she wanted. Each time she edits the plugin, she opens that old session beside the new one and compares them by hand.

The `baseline` grader in Claude Code plugin evals, run with `claude plugin eval`, makes that comparison a pass/fail check. It takes `baseline_file` and `criteria`. The `baseline_file` is the reference transcript, a `.jsonl` file in the case directory. The grader passes when a judge finds that the new run satisfies the criteria at least as well as the reference does.

```markdown
---
type: baseline
baseline_file: good-session.jsonl
criteria: Identifies the outlier rows and explains their effect on the total.
---
```

Equaling the reference is enough to pass. Because a judge scores this grader, each check is a model call that counts against her plan's usage or API bill.